Accepting a second attempt on tasks that fail can take about 40% off the cost of a Claude workload, measured against sending everything at `high` effort. Anthropic's tests found no quality penalty: the pass rate matched the all-`high` run or came out slightly ahead. The added time falls on the failed tasks, which run again. On Claude Platform this lever is re-running failures at higher effort.